**Adding a network share as a directory in Claude Code**

A Windows user who wants Claude Code to work with a network share needs a mapped drive letter as of version 2.1.257. UNC shares are turned away with a message, and so are `/net/<host>` automounts, before Claude Code touches the path at all. This refusal applies to all three ways of adding a directory:

```
--add-dir
/add-dir
additionalDirectories
```